**Q: Claude Desktop shows our organization's sign-in option now, which is great, but how do I know our Claude for Government settings really reach each user?**

Sign in as a provisioned test user and send a message. Check that Claude replies and that the model picker lists the models you expect for that user's seat tier. What the app offers should match the user's product availability settings, and any organization-managed connectors should appear.

For an end-to-end test, set a short banner message on the tenant Config page during rollout. If it appears across the top of the app after sign-in, per-user delivery is working. If sign-in succeeds but none of these settings arrive, re-check the address configured for Claude for Government.